Kwame, a freelance developer, has been asked to estimate how long it will take to add approval-free sign-in to a client's Claude connector. Before quoting, he wants to know what the existing MCP server must already do.

The feature is Enterprise Managed Auth, available on Claude Team and Enterprise plans, in which Claude connects an organization's users automatically after an administrator sets it up. It has prerequisites on the MCP server side. The server must implement MCP authorization, specified at `https://modelcontextprotocol.io/specification/draft/basic/authorization`, and that implementation must include Protected Resource Metadata discovery. The server must also meet Claude's authentication requirements. Kwame audits the client's server against each item, and any gap goes into his estimate as work to finish before Enterprise Managed Auth is added.